"It's only a speed tweak, so can we skip testing?" asks a developer on a code-migration agent built on the Claude API. The pull request deletes several paragraphs of background from the prompt, reworks the cycle of calls the agent makes, and asks for shorter summaries.

All three edits belong to the group of latency levers called loop and output changes: reducing input tokens, changing the agent loop and reducing output tokens. What unites them is that they change what the model sees or what it writes. A model given less background or asked for less text is working under different conditions, so the answer to the developer is no.

The edits go through the eval before they ship. When nothing else sets an order, they are tested after request and display settings (caching, streaming, thinking display) and before tradeoffs such as effort or model choice.